The hook-development skill in Anthropic's plugin-dev toolkit advises: "Focus on prompt-based hooks for most use cases. Reserve command hooks for performance-critical or deterministic checks." In Claude Code plugins, a prompt-based hook (`"type": "prompt"`) uses LLM-driven decision making for context-aware validation, while a command hook (`"type": "command"`) executes a bash command.